Per-customer OAuth access tokens are an optional part of Linked billing in the Claude Platform OAuth beta. They exist for code you don't fully control, like an agent's sandbox that calls Claude for one customer. An app whose customer-billed requests all originate in its own back end has no need for them. Such an app bills its linked customers as its operator service account.